**Q: Links from the chat keep opening inside Claude Desktop. How do I send them to my normal browser?**

Claude Desktop's Code tab asks once, the first time you click an external link in the chat, whether links should open in the Browser pane (its built-in browser) or in your default browser. To change that answer, open the Browser pane's **⋯** menu and use **Open links in built-in browser**. When the option isn't listed there, open **More settings** in the same menu.

For a single link, skip the setting: **Cmd**-click on macOS or **Ctrl**-click on Windows sends it straight to your default browser.